The suggested readability addendum, prompt text for Claude Fable 5, asks that the final message after unwatched work be a re-grounding, not a continuation of the model's working thread. One sentence on what happened or what was found comes first, and supporting detail follows. Arrow chains, hyphen-stacked compounds and labels made up earlier are ruled out. Every file, commit, flag or other identifier that is mentioned gets its own plain-language clause. Where short and clear conflict, the instruction is to choose clear.